`compact_20260112` is the edit type that enables server-side compaction on the tool runner of the `anthropic` Python SDK. It is listed under `edits` in the `context_management` parameter, and the call also passes the beta `compact-2026-01-12` in `betas`. Its `trigger` has the type `input_tokens` and a `value` that cannot be lower than the API minimum of 50,000.

```python
runner = client.beta.messages.tool_runner(
    ...,
    betas=["compact-2026-01-12"],
    context_management={"edits": [{"type": "compact_20260112", "trigger": {"type": "input_tokens", "value": 100_000}}]},
)
```